# How to page through all federation issuers with curl

This procedure retrieves every non-archived federation issuer in an organization through the Claude API's beta endpoint `GET /v1/organizations/federation_issuers`.

**Step 1: Prepare the credential.** The documented command reads its bearer value from a variable named `ANTHROPIC_API_KEY`. Whatever the variable is called, it has to contain an OAuth access token with the `org:admin` scope, from `ant auth login --scope org:admin` or a workload identity federation rule. Admin API keys are not accepted.

**Step 2: Request the first page.**

```bash
curl https://api.anthropic.com/v1/organizations/federation_issuers \
    -H 'anthropic-version: 2026-10-21' \
    -H "Authorization: Bearer $ANTHROPIC_API_KEY"
```

Because `limit` is omitted, the page size falls back to its default of 20. You can choose another size by passing `limit` with any value from 1 through 100.

**Step 3: Read the two response members.** The issuers are in `data`, an array of `BetaFederationIssuer` objects. The other member, `next_page`, is a string or null.

**Step 4: Follow the cursor.** When `next_page` holds a string, send that string back in the `page` query parameter. The cursor is opaque, so copy it as received and do not try to build one yourself. Here `NEXT_PAGE` holds the value from the previous response:

```bash
curl -G https://api.anthropic.com/v1/organizations/federation_issuers \
    --data-urlencode "limit=100" \
    --data-urlencode "page=$NEXT_PAGE" \
    -H 'anthropic-version: 2026-10-21' \
    -H "Authorization: Bearer $ANTHROPIC_API_KEY"
```

**Step 5: Stop at null.** Repeat step 4 with each new cursor until a response has `next_page` equal to null, which signals that there are no more results.